**Using a gcloud token to read an eligibility list**

An access token printed by `gcloud auth application-default print-access-token` fills the `Authorization: Bearer` header when a platform reads an eligibility list version on Google Cloud (Anthropic managed):

```bash
curl https://claude.googleapis.com/v1/projects/$ANTHROPIC_GOOGLE_CLOUD_PROJECT/locations/global/claudeOrganization/invoke/v1/user_profiles/eligibility_lists/$ELIGIBILITY_LIST_ID \
    -H 'anthropic-version: 2026-10-21' \
    -H 'anthropic-beta: platform-efs-attestation-2026-11-05' \
    -H "Authorization: Bearer $(gcloud auth application-default print-access-token)"
```

Two variables complete the URL: `$ANTHROPIC_GOOGLE_CLOUD_PROJECT` for the project and `$ELIGIBILITY_LIST_ID` for the version's `elst_...` ID. Anthropic's approval of the calling platform is still required. The request targets the beta Get Eligibility List endpoint.